**Worked example: answering a teammate who needs the Claude API docs**

A developer has just joined a team that plans to call Claude, Anthropic's AI model, from its own application. She posts a question in the team chat: "I've been looking through support.claude.com. Where does Anthropic keep the documentation for the Claude API?"

Her colleague replies that the site she has open is the Claude Help Center, and that the API documentation is published on Claude Docs. He pastes the link to the API overview page: https://docs.claude.com/en/api/overview.

His reply gives her two things. The first is the name of the site, Claude Docs, so that she knows what it is called when others mention it. The second is the exact address, so that she lands on the API overview directly.

Since the next new teammate may ask the same question, he adds a short entry to the project's README:

```markdown
## Reference
- Claude API documentation (Claude Docs): https://docs.claude.com/en/api/overview
```

Anyone who reads that README now has a link to Anthropic's API documentation on Claude Docs.